**Decision guide: prompt instructions or a Skill for document generation on the Claude API?**

There are two ways to give Claude document-building expertise. You can write the instructions into each prompt, or you can attach a Skill, a package of instructions, code and resources available through the beta API that loads in full only when needed. The estimates below are from the Claude Cookbook Skills tutorial of October 14, 2025.

**If token cost per request matters.** Manual instructions run 5,000-10,000 tokens on every request. A Skill costs a minimal amount for its name and description, rising to about 5,000 tokens when it is used. For a formatted Excel file, the comparison is roughly 8,000 tokens up front without Skills against about 5,000 upon invocation with them.

**If you are budgeting around the 98% figure.** That saving refers only to the initial context. A request that does invoke the skill loads its complete instructions, so plan on about 5,000 tokens for it.

**If consistency matters.** Manual instructions give variable quality. Skills ship with helper scripts that are known to work, letting Claude reuse proven code patterns where it would otherwise generate code from scratch. The stated benefits are better reliability, saved time, and more consistent, professional output.

**If you choose a Skill, plan for the wait.** Generation involves code execution and file creation and usually lasts between 40 seconds and 2 minutes. In a notebook, do not interrupt the running cell. Verify the setup with a minimal example first and raise the complexity gradually.